**Files or downloads the validator couldn’t inspect: file types**

One cause of **Files or downloads the validator couldn’t inspect**, a finding from Claude plugin directory validation, is a binary file of an unaccepted type in the plugin folder. The accepted contents are text files (SVG counts as text), complete PNG, JPEG, GIF, and WebP images, and font files. Any other binary, for example an `.ico`, `.pdf`, or `.zip` file or a compiled executable, gets the plugin held for a reviewer.